**Backing out an experiment that did not help**

Not every edit tried while tuning a Claude-powered app against a fixed eval earns its place, and the edits are made to real project files. The `/claude-api hillclimb` loop therefore stores each round's change as a diff that can be undone without leftovers. Even a first-ever skill file gets one, with `/dev/null` standing in for the missing prior version. The same diff remains afterward as the record of that round's change. Its location is `vN/change.patch`, N being the round.